**Same PHP code on my laptop and on the server, different credentials**

*Locally I'm signed in through the `ant` command line, and production has an environment variable. I'd hate to branch my client setup on which machine it's running on. Any trick?*

No branching is needed. The main client in Anthropic's PHP SDK finds its credential without a key being passed in code:

```php
use Anthropic\Client;

$client = new Client();
```

On the server, `Anthropic\Client` takes the key from the `ANTHROPIC_API_KEY` environment variable. It can also use another configured credential, such as the profile that `ant auth login` sets up, and that covers your laptop. This applies to the client for the Claude API. The Bedrock and Foundry clients in the same SDK look for their own credentials.